**Q: We're deciding whether to adopt openshell-policy for our Claude Managed Agents. Who is it for, and when should we skip it?**

The `openshell-policy` quickstart in anthropics/claude-quickstarts suits teams that run several kinds of agents on sandboxes they host, where a different person decides the agents' limits than operates them, and where you need to show afterwards that the limits held. Its README tells you to look elsewhere in three cases. If one static `policy.yaml` covers your agents, the sibling `../openshell` quickstart already does that. If you run sandboxes on more than one host, it is not the right fit. And if your agents' risk lies in MCP servers or web tools, it does not address that risk, because those never pass through a sandbox.